Several tool calls in a single Claude message, such as weather lookups for two cities, do not wait on one another in the messages tool runner of Anthropic's Go SDK. They execute at the same time, which improves performance, yet their results still come back in the right order and cancellation of the context is respected. The runner achieves this by running the calls in an `errgroup`.